Supply chain teams face two separate jobs: making tactical choices within the network they have today and designing the network they want for tomorrow. A Claude Marketplace listing links Claude to a platform that it says does both. That listing is Optilogic, and its tagline reads "AI-driven supply chain design and decision intelligence."